The `gateway` block for `format: anthropic-messages` gives a self-hosted Claude Managed Agents server the address and model names of a model gateway that accepts Claude API requests. It applies when `inference.provider` is `gateway`.

```yaml
inference:
  gateway:
    url: "https://llm-gateway.example.com/v1/messages"
    format: anthropic-messages
    # Quote every model_map value.
    model_map:
      claude-opus-5-6: "corp-claude-opus"
      claude-sonnet-5: "corp-claude-sonnet"
```

In this format, `url` is the whole URL of the gateway's Messages route, and `{model}` doesn't appear in it. `model_map` pairs each ID that agents can name with the gateway's ID.